Once every quarterly estimated tax date has gone by, there is nothing left to divide a liability across, so Claude is told to state that the balance is due with the tax return and to mention the filing deadline. Before that point, only the quarters still ahead count when the liability is split into payments. These rules for the remaining-quarters division are set by the tax-season-organizer skill in Anthropic's small-business plugin.